**Enabling computer use on Claude Fable 5.2**

A developer who wants the computer use feature while running Claude Fable 5.2 has one change to make, unless the model is being run on Amazon Bedrock, where Anthropic says the change isn't needed. Elsewhere, the developer has to switch toolsets, and the one to switch to is named as follows:

```
computer_toolset_20260801
```